What does a blocked member read after a deny in Claude Enterprise Inference hooks? As many as two pieces of text, divided by a blank line, whether a file or a request was denied. First comes the AI security server's `deny_reason` for that request, if it sent one. Second comes an appended note, which by default tells the user to contact their administrators and which can be turned off entirely. To replace it with your own wording, such as an exception process, enter up to 500 characters under **Custom blocked prompt message**.